A QA engineer must sign off on a review agent that remembers its last pass. Running it twice on unchanged code proves little, since repeating last week's answer would look correct.

The Claude Cookbook recipe "Build a scheduled repository reviewer" tests a resumed Python Claude Agent SDK session by making two changes between cycles. The first fixes a reported finding by adding a zero guard in `app/math_utils.py`, and that finding should come back as resolved. The second plants a new bug in `app/retry.py`, a new file that the first run never read:

```python
def fetch_with_retry(fetch):
    while True:
        try:
            return fetch()
        except ConnectionError:
            time.sleep(1)
```

The retry loop has no limit. When the follow-up run, started with `resume` set to the first session's id, reports it as a new finding, she has proof that the agent looked at the repository as it stands now instead of answering from files it already knew.